**`messages.parse()` or `messages.create()`: a comparison for JSON outputs**

Both methods in the Python and TypeScript SDKs can request JSON outputs, the Claude API feature that holds a response to a schema. They differ in who reads the result.

| | `messages.parse()` | `messages.create()` |
|---|---|---|
| Validation against the schema | Automatic | Left to the calling code |
| Which `text` block is read | The first | The caller picks, and should pick the last |
| JSON that is cut short | Raises an error | Caller checks `stop_reason` first |
| Empty `content` | `parsed_output` is null | Caller checks `stop_reason` first |
| Request with server tools | Not suitable | The right choice |

`messages.parse()` is the recommended default. The row on `text` blocks explains the exception: at `end_turn` the JSON is in the last `text` block, while `messages.parse()` reads the first, so a request with server tools should go through `messages.create()`. In Python, the selection looks like this:

```python
if response.stop_reason == "end_turn":
    json_block = [b for b in response.content if b.type == "text"][-1]
```

After decoding, values are looked up by key, because their order can vary between responses.

Web search is a server tool that shows the trade-off. On Claude Opus 5.6 and Claude Sonnet 5.6 it works alongside structured outputs, but the resulting JSON carries no citations. Turning on the citations feature is not a way around that, since combining citations with structured outputs returns a 400 error. Message prefilling is incompatible with structured outputs too, whichever method sends the request.